# Lab: one Claude request, two Java entry points

**Goal.** Run the same Anthropic Java SDK request as a JDK 25 program and as a program for an earlier JDK, and see which lines change. Set `ANTHROPIC_API_KEY` before starting.

**Part 1.** Anthropic writes its Java samples as compact source files, the JDK 25 format defined by JEP 512. The entry point is a bare `void main()`, and output goes through `IO.println()`.

```java
import com.anthropic.client.AnthropicClient;
import com.anthropic.client.okhttp.AnthropicOkHttpClient;
import com.anthropic.models.messages.Message;
import com.anthropic.models.messages.MessageCreateParams;
import com.anthropic.models.messages.Model;

void main() {
    AnthropicClient client = AnthropicOkHttpClient.fromEnv();

    MessageCreateParams params = MessageCreateParams.builder()
        .maxTokens(1024L)
        .addUserMessage("Hello, Claude")
        .model(Model.CLAUDE_OPUS_5_6)
        .build();

    Message message = client.messages().create(params);

    message.content().forEach(contentBlock ->
        contentBlock.text().ifPresent(textBlock -> IO.println(textBlock.text())));
}
```

Notice the `L` on `1024L`, which makes the token limit a long. The call to `client.messages().create(params)` hands back a `Message`. Its `content()` lists the content blocks, `ifPresent` runs the print only for a block that has text, and the inner `textBlock.text()` yields that text.

**Part 2.** Make two edits for an older compiler:

1. Declare a class and move the body into `public static void main(String[] args)`.
2. Change `IO.println(...)` to `System.out.println(...)`.

The last statement becomes:

```java
message.content().forEach(contentBlock ->
    contentBlock.text().ifPresent(textBlock -> System.out.println(textBlock.text())));
```

**Check.** Compare the two files. The imports, the builder chain and the `create` call are unchanged, because the SDK supports Java 8 and later with identical API calls on each supported JDK.